The technical-quality criteria of the Canopy build plan, part of Anthropic's archived repository anthropics/riv2025-long-horizon-coding-agent-demo, govern how the Canopy project management app is engineered. Build output must stay under 500KB gzipped, with charts excluded from the count. The React component architecture should be clean and modular, and DynamoDB queries should be efficient with proper GSI (global secondary index) design. The app must not leak memory during extended use. Error handling should be consistent, every async operation needs a loading state, and optimistic UI updates are expected where appropriate.